**Worked example: placing responsibilities in a macOS Zoom meeting client**

A developer building a macOS app on the Zoom Meeting SDK has four pieces of logic to place and consults the macOS architecture guide in the Meeting SDK skill of the Zoom plugin. That plugin, which is partner-built and kept in anthropics/knowledge-work-plugins, helps Claude users plan, build and debug Zoom integrations. The guide's reference flow has four stages in this order: the macOS app, the meeting coordinator, the backend signature service and the Meeting SDK.

*Handling what the user does.* User actions enter at the first stage, so this code goes in the macOS app.

*Tracking state and deciding on retries.* The flow assigns state and retry policy to the meeting coordinator, the second stage.

*Rules about roles and tokens.* Role/token policy sits with the backend signature service, the third stage, and not in the desktop app.

*Receiving what the SDK reports.* The Meeting SDK, the last stage, reports through service delegates.

When a colleague asks why the app is divided this way, the developer can cite the three reasons that the guide gives for the split. It "isolates security logic from desktop client," which matches the placement of role/token policy in the backend. It "makes controller/delegate ordering explicit." It also "reduces upgrade regression blast radius," meaning that it limits how far a regression introduced by an upgrade reaches.